# Choosing a filter for List Memory Versions

List Memory Versions is a beta Claude API endpoint (`GET /v1/memory_stores/{memory_store_id}/memory_versions`) that returns the recorded changes in a memory store. All of its filters are optional query parameters, and the right one depends on the question being asked.

**"What did a particular writer change?"** Three parameters select by author.

- `api_key_id` keeps versions written with the API key that has that ID.
- `session_id` keeps versions that a given session wrote.
- `service_account_id` keeps versions from one service account, identified by a `svac_...` value.

**"What happened during a certain period?"** Send date-time values in `created_at[gte]` and `created_at[lte]`. The first sets the earliest creation time and the second sets the latest. Both bounds are inclusive, so a version created exactly at a boundary is returned.

**"How did this one memory evolve?"** Pass its `mem_...` ID as `memory_id`. The parameter remains usable after the memory has been deleted, and the `deleted` version is among the results while that memory's versions are retained.

**"Which changes were of a certain kind?"** Use `operation`, which takes one of three values.

| Value | Meaning |
|---|---|
| `created` | The first version in a memory's lineage |
| `modified` | An update changed `content`, `path` or both |
| `deleted` | The memory was deleted |

Note that `modified` is not limited to update calls. Writes that an agent makes through the filesystem mount also appear as `modified`.